"Why is last night's job still going, when this morning's won't work?" asks a developer on a real-estate listing generator. An agency was offboarded overnight. Its long batch of property descriptions kept running, yet a new run for the same agency failed.

Both outcomes are expected in Claude Managed Agents (beta, header `managed-agents-2026-04-01`). The agency's logins lived in a vault, a collection of one end user's credentials that a session references through `vault_ids` when it is created. The offboarding step called `POST /v1/vaults/{id}/archive`. After that call, future sessions that reference the vault fail, and sessions already running continue.

Continuing does not mean the secrets survive. Archiving purges them, and credentials are re-resolved periodically, so the archival takes effect in running sessions without a restart. The scheduler should stop passing the archived vault's ID when it creates sessions.